**Retrospective: moving a token-based Python job to another AWS region**

Tomás maintained a small Python job that called Claude in Amazon Bedrock, the Messages API served on the `bedrock-mantle` endpoint. He had installed the SDK's Bedrock package and supplied a short-term bearer token (a credential that AWS calls an Amazon Bedrock API key) through the environment, which is how SDK users pass one:

```bash
pip install -U "anthropic[bedrock]"
export AWS_BEARER_TOKEN_BEDROCK="<token>"
```

When he pointed the job at a second region, the token was no use there. He considered three explanations.

*Had it expired?* A short-term token ends at 12 hours or when the AWS session that produced it ends, whichever happens sooner. His was two hours old and the session was still active.

*Were permissions missing?* The token acts with the permissions of the IAM identity that generated it, and that identity needs `bedrock-mantle:CallWithBearerToken` together with `bedrock-mantle:CreateInference`. His had both.

*Was it the region?* Yes. A short-term token is valid solely in the region where it was generated. He made a new one in the second region from the Amazon Bedrock console; one of AWS's token generator libraries would also have produced it.

A colleague proposed a long-term token, also available from the console, to stop the repeated regeneration. Tomás declined. Such a token carries the permissions of the IAM user it belongs to, stays valid until its expiration date, and never expires if no date is set. AWS recommends that type for exploration only.